# Certificates in Claude Desktop: the November 2026 changes

Two kinds of certificate matter to a managed Claude Desktop installation. A client certificate is one the app sends to a site. A gateway certificate is one the app checks when it connects to a gateway. Both were affected by releases in the v5.11492 series.

**Client certificates.** Version 5.11492.0 (2026-11-12) introduced a breaking change in the built-in browser and the preview panes. They send a client certificate only to sites that device management lists in `builtinBrowserClientCertificateHosts`. Any site that requires one stops loading in those panes until an administrator adds it. Where a proxy asks for a client certificate on every site, the value is `*`.

**Gateway certificates.** Version 5.11492.5 (2026-11-13) changed certificate checks for third-party deployments. The rule applies under a company certificate authority (CA) that limits DNS names, and it concerns a certificate that has IP addresses but no DNS name. Such a certificate is refused in either of two cases: its common name is an IP address, or its common name is a domain that the CA does not allow. Turns sent to the gateway keep failing until its certificate lists an allowed DNS name.

**Policy templates.** For administrators who write device policy, v5.11492.0 also added Developer > Export Configuration Template. The command exports ADMX and Profile Manifest templates, and it can cover the settings of standard Claude Desktop, those of third-party inference, or both sets.